Denise advises a couple with a joint account, a rollover IRA, a family trust account and one account whose label is unclear. Before thinking about any trades, she wants to know which accounts are taxable.

When the custodian supplies the data, the portfolio-rebalance-review skill in Anthropic's Claude for Financial Advisors plugin reads tax status from each account's registration type. An individual, joint or trust registration is taxable. An IRA, rollover IRA, Roth IRA, 401(k) or other retirement registration is tax-advantaged.

For Denise's clients, the joint and trust accounts are taxable and the rollover IRA is tax-advantaged. The fourth account is handled differently: a registration that says neither leaves the account's tax status unknown, and Claude is told to say so. Denise sees that account reported as unknown rather than placed in either group.